IDs only, signed with HMAC, sent by POST: that is what reaches your HTTPS endpoint when Anthropic reports a state transition of a Claude Managed Agents session. A handler should not expect more than IDs in the body, since these payloads are deliberately described as thin. The mechanism is the Managed Agents webhook, and you set one up by registering it in the Console.